**Deleted servers in `updated_since` results**

The `updated_since` query parameter on the MCP Registry's `GET /v0.1/servers` endpoint returns incremental results, meaning servers updated since a given timestamp. Those results include deleted servers. An aggregator, a downstream service that persists registry data in its own store, should apply these status changes to its local copy along with the other updates it receives. The MCP Registry is currently in preview.